A developer who wants Claude's help adding evaluations, tracing, datasets, Confident AI reports or iterative improvement loops to an AI application can find a plugin for that work in the Claude marketplace. According to its listing, the plugin supplies skills that cover those five kinds of addition. It is named DeepEval, and its marketplace page is at claude.com/marketplace/plugins/deepeval.